A video file sitting on a user's computer has to be uploaded at console.videodb.io before Claude can work with it through this route. A public video link can simply be shared in chat, and asking "What's in my VideoDB library?" is another way to begin. Each path follows the same first step, connecting an account, in the getting-started instructions for the VideoDB connector.